Commit `a4b0d89` of the anthropics/claude-cookbooks repository contains the last version of the Claude Managed Agents self-hosted sandboxes code that lived in that repository. The code is under `managed_agents/self_hosted_sandboxes` at that commit:

```
https://github.com/anthropics/claude-cookbooks/tree/a4b0d89061bc65769fea7947c080b3b11d938515/managed_agents/self_hosted_sandboxes
```

The examples have since moved to the anthropics/claude-quickstarts repository.